# How to use your own `mcp.server.Server` object with the Python Agent SDK

An in-process MCP server lives inside your Python program, and the Python Agent SDK describes it with `McpSdkServerConfig`. One route to that configuration is to call `create_sdk_mcp_server()`. If you already have an `mcp.server.Server` object, you can write the dict by hand.

**Step 1: fill in all three fields.** The `type` field must be `"sdk"`, `name` is a string, and `instance` holds your server object. None of the three can be skipped.

```python
def sdk_config(server):
    # server is your mcp.server.Server object
    return {"type": "sdk", "name": "inventory", "instance": server}
```

**Step 2: find the server in the status report.** `ClaudeSDKClient.get_mcp_status()` returns an `McpStatusResponse`. The response is a dict, and the list of `McpServerStatus` entries sits under its `mcpServers` key, so index that key before you loop.

```python
def find_server(response, name):
    # response is the value returned by get_mcp_status()
    for entry in response["mcpServers"]:
        if entry["name"] == name:
            return entry
    return None
```

**Step 3: keep your own reference to the server object.** When a status entry includes a `config` for an in-process server, it has the shape `McpSdkServerConfigStatus`. This serializable form of `McpSdkServerConfig` carries only `type` and `name`:

```python
{"type": "sdk", "name": "inventory"}
```

The `instance` is omitted from that report. Code that needs the server object later should hold it in a variable of its own, because reading `entry["config"]["instance"]` raises a `KeyError`.